A founder of an online stationery shop wants a new payment card for advertising costs and needs to change the status of an older one. Before linking her Qonto account to Claude, she checks which card operations exist.

Qonto MCP, which the Qonto plugin in the Claude marketplace uses to bring a business account into Claude, lists these card tools: `create_card`, `change_card_status`, `get_card_iframe_url`, and `create_card_request`. They sit alongside the plugin's stated ability to manage debit, virtual, and flash cards once connected.

For her two tasks, `create_card` is the tool named for making a new card, and `change_card_status` is the one named for altering an existing card's status. Every card action runs with the same access she has in the Qonto app.